Getting Ruby code intelligence in Claude Code requires Ruby 3.0+ in the environment, the language server gem and a marketplace plugin. There are two ways to obtain the gem. One is a line in the Gemfile:

```ruby
gem 'ruby-lsp'
```

The other is a direct install command:

```
gem install ruby-lsp
```

The plugin to install alongside it, which integrates the Ruby Language Server into Claude Code, is called Ruby LSP.